**Installing `mcp` at container start for a test server**

Someone evaluating MCP tunnels, a Claude Platform research preview, can get a working upstream from a stock Python image that installs the `mcp` package and launches `hello_server.py`. The script builds `MCPServer("hello-server")` from `mcp.server`, registers `hello(name: str = "world") -> str` with `@mcp.tool()`, and calls `mcp.run(transport="streamable-http", host="0.0.0.0", port=9000, stateless_http=True)`. Appended to `docker-compose.yaml`, this service is `hello-mcp`.

```yaml
hello-mcp:
  image: python:3.13-slim
  working_dir: /app
  volumes:
    - ./hello_server.py:/app/hello_server.py:ro
  command: sh -c "pip install --quiet mcp && python hello_server.py"
  restart: unless-stopped
```